**Reading a Ruby tool runner loop line by line**

Suppose a Ruby application gives Claude a document search tool whose answers run to many paragraphs. Large results like these are where `cache_control` on a tool result pays off most, since prompt caching lets later API calls reuse that content. The Ruby SDK's tool runner, a beta helper that executes tools and keeps the conversation history, can be stepped by hand to add the marker.

```ruby
client = Anthropic::Client.new
runner = client.beta.messages.tool_runner(
  model: Anthropic::Model::CLAUDE_OPUS_5_6,
  max_tokens: 1024,
  tools: [SearchDocuments.new],
  messages: [{role: "user", content: "Find the onboarding guide for new hires"}]
)

loop do
  message = runner.next_message                          # (1)
  break unless message                                   # (2)

  latest = runner.params[:messages].last                 # (3)
  if latest && latest[:role] == :user && latest[:content].is_a?(Array)  # (4)
    latest[:content].each do |block|
      block[:cache_control] = {type: "ephemeral"} if block[:type] == :tool_result  # (5)
    end
  end

  puts message.content
  break if message.stop_reason != :tool_use              # (6)
end
```

1. `next_message` advances one turn. When it returns, the runner has already run the requested tools and appended their results.
2. The first exit applies when no message comes back.
3. Ruby offers no hook that delivers tool results, so the code reads them from the end of `runner.params[:messages]`. The only time to edit them is now, before the following request carries them to Claude.
4. Three tests protect the edit: the entry must exist, its role must be `:user`, and its content must be an array.
5. Only `:tool_result` blocks are touched, and the change is made in place.
6. The second exit applies once the stop reason is anything other than `:tool_use`.

`SearchDocuments` stands for the application's own tool class, defined elsewhere.